Claude Cookbook includes a Citations recipe, available at https://platform.claude.com/cookbook/misc-using-citations. Its subject is how to ensure the accuracy and explainability of information. The topic bears on legal summarization, where proper attribution and citation are crucial to credibility, and where Claude can be prompted to include citations for the legal points it references so that professionals can review and verify a summary more easily.